Swapping one tester for another on a Linked billing app on Claude Platform (beta) can stall halfway. Suppose you type the new address in the **Test users** list and click **Add**. That edit is still unsaved, so the Claude Console refuses to remove the saved tester. Click **Save changes** (or **Discard**) on the **Settings** tab first. Then take out the old address and confirm, bearing in mind that the connections this person approved will end. No further save is needed, since the confirmation button, **Remove**, finishes the job.